A supervising analyst must sign off on a forecast workbook and asks herself what "good enough" should mean beyond having the right worksheets and row counts.

The success criteria for Task 2 (Financial Modeling) of the initiating-coverage skill, in Anthropic's anthropics/financial-services repository, describe how a successful model behaves. It is fully dynamic: changing an assumption updates the model. It balances properly, in both the balance sheet and the cash flows. It is auditable and easy to follow. It supports valuation analysis with proper free cash flow (FCF) calculations, which matters because Task 3 (Valuation) draws on the model's DCF inputs and projected financials.

She can test these in turn by altering one assumption and watching the outputs move, reading the balance check, following formulas back to their inputs, and reviewing the FCF lines. The repository says its outputs are drafts for review by a qualified professional.